Workspaces within a single Google Cloud project do not restrict a self-hosted worker for Claude Managed Agents (beta) on Claude Models on Google Cloud (Anthropic managed). The worker, which is your own process for serving sessions in a sandbox, holds an IAM role, and that role is in force for every workspace the project contains. Dividing the project into more workspaces therefore leaves the worker's reach as wide as before. Untrusted workloads on this platform each need a separate project.